# Test cases for a quiet-turn reminder in a Claude Fable 5.2 harness

The harness under test is the code that runs Claude Fable 5.2's tool loop. After several consecutive silent steps, it appends this reminder following the latest tool results:

```text
The user hasn't heard from you in a while: say in a few words what you're doing, then continue.
```

Anthropic's testing on multi-turn coding tasks found that this reminder shortened the longest silent stretch by about half, without a noticeable rise in tokens or time.

| Case | Expected result |
|---|---|
| A tool-calling step contains a `text` block | Not silent; the consecutive count starts over |
| A step contains a `thinking` block with text | Not silent |
| A step has no `text` block and only empty `thinking` blocks | Silent; the count goes up |
| `display` is `"omitted"` | Invalid setup: all `thinking` blocks are empty, so count under `"updates"` or `"summarized"` |
| The reminder fires | It is a turn-scoped system message with `clear_at: "next_user_message"`, and the request carries the beta header `mid-conversation-system-clear-at-2026-08-21` |
| A later request is built | Every earlier reminder is still in `messages`, word for word |

The last case guards against a tempting cleanup. Dropping or rephrasing an old reminder is an edit to an earlier turn, and it invalidates the thinking blocks that come after it. For the `display` case, note that `"updates"` is itself beta and needs the `thinking-display-updates-2026-08-18` header.

One more case covers deployment. The reminder depends on mid-conversation system messages, so on a platform without them, or wherever the harness can't add the reminder, check that the system prompt of new conversations contains this line instead:

```text
Every few tool calls, give the user a one-line update on where things stand.
```

On workflow automation tasks in Anthropic's testing, that sentence cut most long silent stretches.